After a merger, Henrik inherits laptops where company policy for Claude Code may arrive from several places at once. He has been logging in remotely to see which ones each machine reads.

The `managed_settings.sources` attribute of the `claude_code.managed_settings_resolved` OpenTelemetry event (Claude Code v2.1.274 or later) answers this from his telemetry backend. It is an array of strings naming each managed source that delivers at least one policy key, ordered from highest priority to lowest.

Henrik needs to read it carefully. A listed source isn't necessarily in effect, because the array includes sources whose keys don't apply under the `first-wins` source behavior. A missing source isn't necessarily absent from the machine: Claude Code omits one that carries only control keys and one it couldn't read. An empty array means no managed source delivers a policy key on that session.